`policy_categories` is an optional array in the body of a Respond to Review Case request, a beta Claude API call that sends an organization's conclusion on messages that Anthropic flagged. It lists the policy categories that the organization found were violated. Send one to four values when `determination` is `violation`, and none when it is `no_violation`. Each value can appear once, and the values need not match the categories on the compliance review case itself.

```json
{
  "determination": "violation",
  "policy_categories": ["cyber", "fraud"]
}
```